**Briefing for an engineering manager: what the self-hosted server does with trust and secrets**

Before the team commits to self-hosted Claude Managed Agents, these are the points on access, identity and credentials.

*Getting in.* The product requires access, and the request goes to your Anthropic account team. Engineers who belong to a Claude Console organization that already has access only sign in to the Claude Console and switch to that organization.

*Telling agents apart.* Outside systems can learn which agent is calling. The server signs a short-lived JSON Web Token (JWT) carrying the agent's name and attaches it to that agent's MCP calls. An MCP server or gateway verifies it with public keys that the team publishes, which lets it assign access agent by agent.

*Holding the signing key.* There are three settings to choose from:

| Setting | Where the private key is |
|---|---|
| `key_file` | A file, such as `/run/cma-server/agent-identity/signing-key.pem` |
| `key_secret` | Your secret manager |
| `kms_key` | AWS KMS or Google Cloud KMS |

The second and third options avoid files.

*Holding the credentials that agents use.* Vault credentials are kept by the server in AWS Secrets Manager, Google Cloud Secret Manager, HashiCorp Vault, or Azure Key Vault. Environment variable credentials address a different need: an agent's commands call a service, yet the sandbox contains nothing but a placeholder. A component called the egress gateway inserts the real value into the agent's requests.

*Decisions to make.* Pick the secret manager, pick one of the three key settings, and name the person who will publish the public keys.